The environment key of self-hosted Claude Managed Agents is scoped to a whole environment: it can read events and post tool results in every session there. Code that an agent runs can call the server with any credential in its sandbox, so two rules follow. Give each session a sandbox of its own, and keep the environment key out of that sandbox. The getting-started stack and the Kubernetes deployment stack do both.